**Setting Claude Code effort through configuration**

*I'd rather not type slash commands. Can Claude Code's effort level come from config or from my shell environment?*

Both work, and both apply to current and future sessions. Effort is the level that tells the model how many resources to spend on a task. In your settings file, set `effortLevel` to one of `low`, `medium`, `high` or `xhigh`. Alternatively, set the `CLAUDE_CODE_EFFORT_LEVEL` environment variable to a level name or to `auto`:

```bash
export CLAUDE_CODE_EFFORT_LEVEL=high
```

Max is not among the `effortLevel` values. Claude Code treats max as session-only unless you set it through the environment variable.